# How to manage API keys with the Claude API's Organization endpoints

These steps cover finding, inspecting, changing and switching off an organization's API keys. In each path, `{api_key_id}` stands for the ID of the key.

**1. List the keys.**

```
GET /v1/organizations/api_keys
```

**2. Inspect one key.** This Admin API endpoint looks up a single key in your organization by its ID and returns information about it. It requires an Admin API key and is intended for programmatic key management.

```
GET /v1/organizations/api_keys/{api_key_id}
```

The response never includes the key's secret value. If you want to view or create your own API keys, use the API keys page in the Claude Console.

**3. Update a key.** Send a POST to the same path that you used for retrieval.

```
POST /v1/organizations/api_keys/{api_key_id}
```

**4. Turn a key off temporarily.** Disabling leaves the key off until it's enabled again. The enable endpoint turns a disabled key back on.

```
POST /v1/organizations/api_keys/{api_key_id}/disable
POST /v1/organizations/api_keys/{api_key_id}/enable
```

**5. Turn a key off permanently.** Revoking turns the key off for good.

```
POST /v1/organizations/api_keys/{api_key_id}/revoke
```

A revocation can't be undone. If there is any chance that the key will be needed again, step 4 is the reversible option, because a disabled key can be enabled later.